How an outside service authenticates decides how you connect it to Claude in Slack through a Claude Tag Bundle. With an OAuth sign-in or a client secret, go to claude.ai and add a connector to the Bundle. Where no credential is involved, allow the service's host. To reach GitHub, give the Bundle repositories. None of these three routes involves creating a Bundle credential with the Claude Tag API, the beta API for Claude Enterprise organizations.